**Your own OAuth client for an MCP server behind an MCP tunnel**

Your own OAuth client is a client that you register with the authorization server yourself so that Claude Enterprise members can sign in to an MCP server reached through an MCP tunnel. It is needed when the authorization server supports neither dynamic client registration nor Claude's OAuth client, which uses a Client ID Metadata Document. During registration, set the callback URL to this value, and record the client ID:

```text
https://claude.ai/api/mcp/auth_callback
```